Mojo — Pocket Capture, a Claude marketplace connector for asking about leads captured through QR codes, links and forms, states its intended user in its listing. It says the connector is built for "the operator who wants more leverage over their pipeline, not more process." That description of the audience is the listing's own claim about the connector.